`claude.ai`, `claude.com`, and `platform.claude.com` are the hosts Claude Code uses for sign-in and token refresh in a setup for Claude Enterprise's HIPAA configuration. `downloads.claude.ai` is needed for the native installer and its updates, and `mcp-proxy.anthropic.com` is needed for connectors from claude.ai. Allow each whole host over HTTPS on port 443. Some uses need further hosts: the Code tab and Cowork in Claude Desktop, the update checks of npm and Homebrew installs, and features such as plugin installs.